An office manager's workflow involves pulling files from one folder window to another, and the contractor automating it must decide how to represent pressing the button, moving, and letting go. The computer toolset of the Claude Messages API has three relevant actions. `left_click_drag` describes the whole movement in one step: it clicks and drags the cursor from `start_coordinate` to `coordinate`, and its input type is `ComputerLeftClickDragInput`. The other two separate the press from the release. `left_mouse_down`, with input `ComputerLeftMouseDownInput`, presses and holds the left mouse button at the current cursor position. `left_mouse_up`, with input `ComputerLeftMouseUpInput`, releases the left mouse button. For a file with a known start point and a known destination, the contractor can rely on `left_click_drag`, since it names both ends of the drag.